**Q: This is my first time running nf-core/atacseq on real samples, and the parameter list is a bit intimidating. What does a bare-bones command look like?**

The bio-research plugin's reference for nf-core/atacseq gives this minimal run for version 2.1.2:

```bash
nextflow run nf-core/atacseq -r 2.1.2 -profile docker \
    --input samplesheet.csv --outdir results --genome GRCh38 --read_length 50
```

Reading it left to right, the command names the version (`-r 2.1.2`), uses the `docker` profile, takes its input from `samplesheet.csv` (the CSV that lists your samples, their paired FASTQ files and replicate numbers) and writes to `results`. The last two options set the genome to `GRCh38` and the read length to 50, which the reference describes as the read length for MACS2 optimization. MACS2 produces the pipeline's peak calls.